The On-Call Kit's deploy-rollout triage reference addresses deploys that stop fleet-wide while the deploy system is healthy. If an org-wide policy or admission change took place in the window, the usual meaning is that an enforcement layer is rejecting what it used to accept, since enforcement fails closed. The reference directs the investigator to read the admission log for the named policy and to route the issue to the policy owner along with the exact rejection line.